**Rollup Breakdown report (TRES Finance)**

The Rollup Breakdown report, found in the TRES dashboard, gives the detailed view of which raw transactions a rollup aggregated. A rollup in TRES Finance merges repetitive sub-transactions into one daily or monthly entry while preserving the originals. This breakdown is not available through the TRES Finance MCP connector, a limitation noted in the tres-rollup-rules skill of the plugin for Claude Code.